**Postmortem: a cleanup step that broke tool-use conversations**

**Impact.** Some follow-up requests from a Python agent to the Claude API failed with a 400 `invalid_request_error` during tool use.

**Symptom.** Each error message opened with a position, such as `messages.1.content.0`, which identifies the offending block. It also contained this text:

```text
`thinking` or `redacted_thinking` blocks in the latest assistant message cannot be modified. These blocks must remain as they were in the original response.
```

**Cause.** A helper trimmed each assistant turn before resending it. `message` is the response from the Anthropic Python SDK:

```python
kept = []
for block in message.content:
    if block.type == "redacted_thinking":
        continue
    if block.type == "thinking" and not block.thinking:
        continue
    kept.append(block)
```

Both `continue` branches are wrong. A request can get this 400 when its thinking blocks differ from what the API returned. With tool use, all `thinking` and `redacted_thinking` blocks from the assistant turn must go back exactly as received, and a block with an empty `thinking` field is no exception.

**False lead.** The first attempted fix was setting `prefix_mismatch_behavior`, on the assumption that the prefix check had failed. That check is a separate failure with its own wording: its error says that a block is bound to a different conversation. Setting `prefix_mismatch_behavior` might not clear a modified-block error.

**Fix.** The two branches were deleted. Any remaining code that selects content blocks by type before resending now keeps both `thinking` and `redacted_thinking`.